A logistics company has two old services heading to Claude Opus 5.6: a route explainer on Claude Opus 4.5 and a claims summarizer on Claude Opus 4.1. Each request carries a string of opt-in headers that nobody has touched in a long time.

Claude Opus 5.6 needs fewer beta headers, so several can go:

* Both services remove `interleaved-thinking-2025-05-14`.
* The Claude Opus 4.5 service also removes `effort-2025-11-24`.
* The Claude Opus 4.1 service also removes `token-efficient-tools-2025-02-19` and `output-128k-2025-02-19`.

After the cleanup, the team checks what remains on each call. A request that no longer uses any beta feature should be sent with the SDK's standard Messages method, which in Python is `client.messages.create(...)`.